**Report-builder output template: two artifacts per run**

The report-builder skill belongs to Anthropic's small-business plugin, which lives in the anthropics/knowledge-work-plugins GitHub repository. Its output template tells Claude to produce two artifacts on every run, in a set order: a chat summary first, then an XLSX workbook (a spreadsheet file). The two are not equals. In the template's words, "The summary is the product. The workbook is the appendix."